**The Vertex AI credentials card in Claude Desktop**

The Vertex AI credentials card holds the Google Cloud details that Claude Desktop needs for Agent Platform (Google managed). Put your project ID in GCP project ID and a region in GCP region; the region can be `global`. Then provide exactly one credential source. The GCP credentials file path field accepts the file that this command produces:

```bash
gcloud auth application-default login
```